Quoting a house move means estimating volume, checking truck availability, measuring the route, fetching toll costs and applying seasonal rates. A moving company's agent on the Claude API does these as five back-and-forth exchanges, and each raw answer lingers in the conversation afterward.

Programmatic tool calling on Claude Platform fits a chain like this. Normally each step is a roundtrip: a `tool_use` block requesting the call and a `tool_result` block returning the output. With programmatic tool calling, Claude writes one script instead, Anthropic's code execution sandbox runs it, and the script calls all five functions from within the sandbox. Five roundtrips collapse into a single code block. The truck listings, toll tables and other intermediate results are never added to the conversation history, so they do not consume the context window on later turns.